**One catch block handles every failure on my thread continue requests. Should I split it, and along what lines?**

Split it in two for Resumable Messages (beta) on Claude API message threads. An `error_code` that begins with `thread_` is handled according to the message thread error table. A `resumption_` code, a 429 error, or a 5xx error is handled according to Resumable Messages troubleshooting.

The `thread_` branch has an extra duty. Working through such an error can hand you a newer response than the one you tried to continue from. Process it as the next response of the same turn. If that newer response paused, replace your saved resumption token with its token and use the new one from then on.